"Fix the principle, not the example" is the rule behind a loop that turns auditor feedback into better agent instructions. Auditors use an internal app to comment on both the medical codes an agent produced for a batch and the reasoning behind them. Tags on each correction (diagnosis, procedure or another category) lead Claude Code, reading from the database, to the relevant guidance, which it rewrites or extends when a case is genuinely new. Changes are made against versioned instructions and tested on the records that failed. Uriah Israel described this loop at Cainex, where he is CTO, for Anthropic's August 2026 "Claude Code guide for startups."